**Once `/legal-clinic:client-intake` writes the intake summary, is that the finished document for the file?**

It isn't meant to be. The client-intake skill in Anthropic's claude-for-legal legal-clinic plugin says it does not produce a final document and calls the summary "a starting point." The law student is expected to do three things with it: read it, correct anything that was mischaracterized, and build the analysis from it.

The summary's format reflects that status. It opens with the label `[AI-ASSISTED DRAFT — requires student analysis and attorney review]` and includes verification prompts for the student, such as confirming a deadline date from the actual notice or court document rather than from the client's memory. If the write-up misstates something the client said, fixing it is the student's job.